The scripts behind a recipe app's content pipeline each build their own API client, and a developer has started editing them one by one to insert the address of the team's own agent server.

With self-hosted Claude Managed Agents, two environment variables do that job. The official SDK and the `ant` CLI take the server address from `ANTHROPIC_BASE_URL` and the key from `ANTHROPIC_API_KEY`. Once both are set in a terminal, a Python client with no arguments talks to the self-hosted server:

```python
from anthropic import Anthropic

client = Anthropic()
```

Every `ant` command in that terminal goes there too:

```bash
ant beta:agents list
```

Raw HTTP requests are the exception, because their URL spells out the host. In a cURL command, substitute `$ANTHROPIC_BASE_URL` for `https://api.anthropic.com` before running it.